# Worked example: one `drive.py` run against the computer-use-demo

The `verify` skill of the computer-use-demo (in Anthropic's claude-quickstarts repository) includes `drive.py`, a Playwright script that operates the demo's Streamlit UI. Playwright can go in any venv:

```sh
pip install playwright && python -m playwright install chromium
```

The script's usage line is:

```
drive.py <port> <model|-> <tool_version|-> <prompt> <outdir> [wait_secs]
```

The skill's own example fills it in like this:

```sh
THINKING=Adaptive python drive.py 18501 claude-sonnet-5 computer_toolset_20260801 \
  "Take a screenshot, then zoom in on the taskbar and list the icons." out/ 240
```

Here the port is 18501, the model is `claude-sonnet-5`, the tool version is `computer_toolset_20260801`, results go to `out/`, and the script waits up to 240 seconds instead of its default of 180. A `-` in the model or tool version position would have left that setting at its default. `THINKING` accepts `Off`, `Adaptive` or `Extended` and clicks the matching radio button; adding `TOKEN_EFFICIENT=1` would tick the "Enable token-efficient tools beta" checkbox.

Afterwards, `out/chat.txt` holds the rendered conversation with its `Tool Use: <name>` lines and any error box with its traceback. Each API round trip gets an `out/exchange-NN.txt` file, and the skill says to inspect `tools`, `anthropic-beta` and the `tool_use` / `tool_result` blocks there rather than rely on the chat rendering. Full-page screenshots include `out/02-chat.png` and `out/04-http-logs-expanded.png`.

The skill suggests further probes: an older model paired with a newer tool version, which should yield a clean 400 in the error box and not a crash; switching Thinking to Off before the first message; and changing models mid-session.